To save a step, a developer at an online auction house plans to paste a newly issued Claude Enterprise credential straight into the config file of the agent that ships logs to the security team's SIEM, then commit the file.

That file and that repository are two places the secret must never go. A Compliance Access Key, used with Claude's Compliance API, should be treated like a production database credential: stored in a secrets manager, never in source control or SIEM forwarder configuration. Depending on its scopes, it can read every chat in the organizations it covers or permanently delete content.

Timing matters as well. The secret starts with `sk-ant-api01-`, and claude.ai displays it in full only once, right after **Create** is clicked. The owner who creates the key should have the secrets manager open and copy the value into it at that moment.